**What kinds of agent can receive handed-off work?**

An agent in a Claude Managed Agents (beta) session can pass work to an agent you created earlier and listed, or to an unsaved one defined at hand-off time. The first is called a predefined agent and the second an inline agent; no third kind exists. The choice is independent of the hand-off mechanism: direct delegation (`subagents`) and dynamic workflows (`workflows`) each accept both. These two settings belong to the `multiagent_20261001` type of the `multiagent` block, which is unavailable on Amazon Bedrock.